A ski resort publishes a free daily snow report that Claude writes overnight. Skiers only read it and have no chat box, so the developer plans to describe the organization as staff-only while enrolling in extra safeguards.

That answer would be wrong. Before the terms for Enterprise Frontier Safeguards (EFS, in beta on Claude Platform) are accepted, the Verification Portal can ask how the company uses its organization and linked organizations, and whether each one processes protected health information (PHI). **Internal use** means only the company's team uses Claude, such as for coding help. **Customer use** means people outside the business use the product or service, even if it's free or end users cannot prompt the model. The snow report is **Customer use**.

The answer about use can take effect immediately, and the resort can't switch back from **Customer use** by itself.